**`*.frame.claudeusercontent.com` and the `CONNECT` request in Claude Code**

`*.frame.claudeusercontent.com` is the host that artifact content comes from. When Claude Code runs behind a proxy set in `HTTPS_PROXY` or a related variable, its first step is to send the proxy a `CONNECT` request, which asks for a tunnel to that host. The HTTP status shown in a "proxy refused the connection" message is the proxy's reply to this `CONNECT`. It is not a response from the artifact host, which received nothing and never answered.